**Q: I'm parsing `claude_code_team_memory_acl_updated`. With `action` of `set`, how do I distinguish a newly added group from a changed permission, and what did a removed group have?**

Compare the two optional level fields on this Claude Compliance API activity, which tracks RBAC groups on the Claude Code team-memory access list. `access_level` is the level granted when `action` is `set`. `previous_access_level` is the level the group had before the change.

When the group wasn't previously in the access list, `previous_access_level` is absent, which is what you see for a new addition. When a `set` event carries `previous_access_level`, the group was already listed, and the two fields give you the before and after. For an `action` of `removed`, `previous_access_level` holds the access level that was removed. Both fields are nullable strings.